**EFS ZDR: what it permits and what it bars**

EFS ZDR, in beta, is the zero data retention arrangement tied to Enterprise Frontier Safeguards (EFS). It permits use of Covered Models, which otherwise require 30-day data retention: Claude Opus 5.6, Claude Fable 5.2, 5.1 and 5, and Claude Mythos 5.2, 5.1 and 5. The organization has to qualify for EFS and set it up. It bars protected health information (PHI): don't send PHI to any workspace that uses EFS.